**Q: We're a polyglot shop. What are the region and workspace options called in each SDK for Claude Platform on AWS?**

The names follow each language's conventions. You pass them when creating the client, and they override the `AWS_REGION` and `ANTHROPIC_AWS_WORKSPACE_ID` environment variables.

| SDK | Region | Workspace |
| --- | --- | --- |
| Python | `aws_region` | `workspace_id` |
| TypeScript, PHP | `awsRegion` | `workspaceId` |
| Go | `AWSRegion` | `WorkspaceID` |
| Java | `.region()` | `.workspaceId()` |
| Rust | `.region()` | `.workspace_id()` |
| C# | `AwsClientOptions.AwsRegion` | `AwsClientOptions.WorkspaceId` |

You can override just one and let the other come from the environment. The Claude Platform on AWS client, which is in beta, fails with an error when it finds no workspace ID. It also fails when it needs a region and can't find one.